OAuth clients present themselves to a token endpoint in different ways, and an `mcp_oauth` vault credential in Claude Managed Agents (beta) records which one its refresh call should use. Sending the client secret in the POST body corresponds to `client_secret_post`; sending it through HTTP Basic authentication corresponds to `client_secret_basic`; a public client corresponds to `none`. The chosen value goes in the field `refresh.token_endpoint_auth.type`.